Re-adding tags is sometimes necessary after a claude.ai project moves from classic to the new projects experience, and the timing of the move tells you when to check. If it happened on or before November 30, 2026, the new project might need its project tags (beta) applied a second time. Normally, though, the upgraded project receives the classic project's tags as part of the upgrade.